**A 200 status does not rule out a streaming error**

On a streaming call to the beta Claude Messages API, timing decides how an error looks. A request rejected ahead of the stream gets its error code together with the matching HTTP status, such as 400 or 403. After the stream begins, the status has been set to 200, and any subsequent error travels inside the stream without its own status. To identify that error, read `error.details.error_code` when present and fall back on `error.type` otherwise.